An `fs.ReadStream` is a valid file upload value in the Anthropic TypeScript SDK, but a stream has no content type, and the SDK sends untyped uploads as `application/octet-stream`. Wrapping the stream in the `toFile` helper lets you state the type in the third argument:

```typescript
import fs from "node:fs";
import Anthropic, { toFile } from "@anthropic-ai/sdk";

const client = new Anthropic();
await client.files.upload({
  file: await toFile(fs.createReadStream("/path/to/file"), undefined, {
    type: "application/json"
  })
});
```